Every morning Hana, a data analyst at a bike-share company, exports her Anthropic API key by hand in a fresh terminal before she launches her TypeScript chatbot. She already keeps the key in a `.env` file and would like the program to read it from there.

The TypeScript version of the Model Context Protocol (MCP) "Build an MCP client" tutorial does this with the `dotenv` package. Besides its MCP imports, the top of its `index.ts` contains:

```typescript
import Anthropic from "@anthropic-ai/sdk";
import readline from "readline/promises";

import dotenv from "dotenv";

dotenv.config({ quiet: true }); // load environment variables from .env
```

The call `dotenv.config({ quiet: true })` loads the variables in `.env`, so `ANTHROPIC_API_KEY` is available as `process.env.ANTHROPIC_API_KEY`. `Anthropic` is the default import from `"@anthropic-ai/sdk"`, and `readline` comes from `"readline/promises"`. Hana keeps `.env` listed in `.gitignore` so that the key stays secure.